MCP tunnels let Claude use a Model Context Protocol (MCP) server that can't have a public endpoint. Take an internal knowledge base whose MCP server is private: a tunnel gives Claude a path to that server, so Claude can search the knowledge base while the server stays private. Claude Platform offers tunnels in research preview, and Claude Enterprise has them available. A server that is already reachable from the internet should be connected directly instead.